At a manufacturing firm, the last migration step for self-hosted Claude Managed Agents on Google Kubernetes Engine (GKE) half works. Pods, Services and volume claims accept their edits, but an admission policy on the cluster refuses every change to a Secret.

This is step 6 of the move from Agent Sandbox `v1alpha1` to `v1beta1`, which updates owner references. The fix is to leave Secrets out of the loop by omitting `secrets,` from the resource list:

```bash
for object in $(kubectl -n cma get pvc,pods,services -o jsonpath='{range .items[?(@.metadata.ownerReferences[0].apiVersion=="agents.x-k8s.io/v1alpha1")]}{.kind}/{.metadata.name} {end}'); do
  kubectl -n cma patch "$object" --type=json -p '[{"op":"replace","path":"/metadata/ownerReferences/0/apiVersion","value":"agents.x-k8s.io/v1beta1"}]'
done
```

Skipping Secrets adds a continuing duty. Whenever a sandbox from before the move is deleted, the operator deletes the Secrets whose names start with `<sandbox-name>-nonce`. Otherwise, that sandbox's session can't get a new sandbox.